**Finding out which duplicate plugin is running its hooks (Claude Code v2.1.296 or later)**

When two plugins with one manifest name are enabled from separate marketplaces, only one gets its hooks, and you may need to know which. Claude Code attaches a note to the copy that lost out, and the note identifies the copy that took the name. You can read it in two places: in the left-out plugin's details, or by running `/plugin` during the session and opening **Errors**. The note needs v2.1.296 or newer.